When text in a Claude Code fullscreen session (a research preview renderer) looks stale or sits in the wrong place, the remedy is to have the whole screen redrawn on each frame instead of only the cells that changed. The switch for that is the environment variable `CLAUDE_CODE_ALT_SCREEN_FULL_REPAINT`, given the value `1`. A Windows PowerShell user assigns it first and then starts the CLI:

```powershell
$env:CLAUDE_CODE_ALT_SCREEN_FULL_REPAINT = "1"
claude
```

Someone on macOS or Linux puts it on the same line as the command:

```bash
CLAUDE_CODE_ALT_SCREEN_FULL_REPAINT=1 claude
```